**A teammate left `AWS_BEARER_TOKEN_BEDROCK` in our shared shell setup. Does that change how `ant` authenticates when it calls Claude on Amazon Bedrock?**

It does. When Anthropic's `ant` CLI sends a request to Bedrock's `bedrock-runtime` endpoint, its normal behavior is to sign that request with credentials from the default AWS credential chain. The exception is `AWS_BEARER_TOKEN_BEDROCK`: while that variable is set, `ant` doesn't sign with the credential chain. If you want the chain's credentials used, unset it.

This applies to the latest version of `ant` once it is aimed at Bedrock through `ANTHROPIC_BEDROCK_REGION` or `--bedrock-region`. An `ANTHROPIC_API_KEY` is no substitute for AWS credentials here. It takes precedence over the region and can route the request away from Bedrock, so leave it unset.